Instructions that should apply to every Cowork task belong in Global instructions, in Claude Desktop's Settings, when the files in `~/.claude/CLAUDE.md` and `~/.claude/rules` aren't loading. Since the release of v18.19841.1 on 2026-12-01, Cowork and Chat in third-party (3P) deployments skip both of those locations under one condition: the home folder, or any folder above it, is listed in `allowedWorkspaceFolders`.